A backend developer named Oren added a tool server to his company's Claude app, and it won't connect. He has been opening log files at random, hoping to spot an error.

Claude Desktop on third-party (3P) splits its logs by topic, so he can go straight to the right one. The logs directory contains:

- `main.log`: application and configuration-validation events
- `ssh.log`: SSH connection events
- `cowork_vm_node.log`: sandbox VM activity
- `claude.ai-web.log`: renderer events
- `mcp.log` and `mcp-server-<name>.log`: MCP connection events

Oren's tool server uses MCP, so `mcp.log` and the `mcp-server-<name>.log` file with his server's name are the places to start. If he suspects a bad configuration value, `main.log` records validation events. The directory is `~/Library/Logs/Claude-3p/` on macOS and is under the application-data directory on Windows and Linux.